**In the oncall-kit sample thread INC-2008, the responder scopes and checks the timeline before opening a log, right?**

Yes. INC-2008, a fictional test fixture in the anthropics/oncall-kit repository, follows that order after a `ci-failure-rate` alert fires. The made-up responder first scopes the failure rate by pipeline for 6 hours against the previous day:

```
sum(ci.test.failures) by (pipeline)
```

Next comes a timeline check of the releases feed and merges to `ci/` paths in the last 2 hours. The responder then pulls one full failure log from the log store, "reading it honestly, not just the summary." The named root cause is a bumped shared fixture dependency, with failures across repos, and the fix is pinning that dependency. The incident is resolved at +37m, once metrics are back to baseline.